One million tokens of context and as many as 128K tokens of output are the two size limits that Anthropic gives for its new small model. The 1M figure is the context window, which is how much text the model can hold in view, and the 128K figure is the longest output it can write. Both belong to Claude Haiku 5.5 (`claude-haiku-5-5`).